trade-study-report, the trade study skill in the Claude for Manufacturing plugin, handles hard constraints apart from scoring. Scoring rates each design option against weighted criteria, while constraint compliance is a separate check. If an option violates a hard constraint, the skill disqualifies it rather than giving it a lower score. A disqualified option is kept out of the ranked comparison and appears in its own list with the violated requirement named.